Not every built-in Model Context Protocol (MCP) server in Claude Code starts switched on. Some, such as `computer-use`, default to off, so they're handled by opting in and not by opting out. Claude Code keeps the record of those opt-ins for each project in the file `~/.claude.json`, in the list named `enabledMcpServers`.